# Ontora in the Claude Marketplace

Ontora is a connector listed in the Claude marketplace at claude.com/marketplace/plugins/ontora. Its listing describes Ontora as a way for companies to understand how work gets done, uncover bottlenecks and improve processes. The knowledge behind this comes from the company's own employees, and Ontora gathers it through AI-led conversations.

The connector supports two kinds of work inside Claude: drawing on knowledge that employees have shared, and organizing the interviews that collect it.

**Asking about the organization.** A user can put questions about their organization to Claude. According to Ontora's listing, the answers are grounded in the team's knowledge and in source evidence. The user can locate relevant people, teams and processes, explore how they relate to one another, and review the supporting quotes, transcripts and reports.

**Organizing interviews.** Ontora arranges employee interviews into interview campaigns. An interview campaign is a group of interviews around a shared topic. Through Claude, a user can define what they want to learn, then create and edit campaigns, add participants and track progress. Campaigns can also be started, paused or resumed from Claude.

One of these actions can reach other people. The listing warns that "Starting a campaign can send invitations to participants."